"Are you open Saturday?" That is the whole message a bike repair shop receives. The owner has seen drafted answers that spend two paragraphs on greetings before getting to the point, and he ends up retyping them.

Two rules in the inbox-manager skill, part of Anthropic's Small Business plugin, apply to every draft Claude writes for him. The first is to answer the question first. Customers ask specific things, and a reply that opens with pleasantries and reaches the answer in paragraph three is one the owner rewrites.

The second is to match the length of the incoming email, so a one-line question gets a one-line answer. The skill's reply-drafting reference explains that padding a short reply to look thorough wastes everyone's time and reads as a template. The Saturday question therefore calls for a single line with the answer in it.